**Fallback credit**

Fallback credit is a beta feature of Claude Platform that lets a developer retry a refused request on another model without paying to cache the conversation twice. Its beta header is `fallback-credit-2026-07-01`. A refusal can come with a credit token, which the retry presents as `fallback_credit_token` within 5 minutes. The beta is available on the Claude API, Amazon Bedrock (including bedrock-runtime), Claude Platform on AWS, Claude Models on Google Cloud (Anthropic managed and Google managed) and Microsoft Foundry.